**Being able to attest means being able to clear**

Members who can attest on claude.ai's Security posture page can also clear attestations, an action that permanently deletes the saved comment. To reach it, open a control's details and look at the end of the attestation's line. A trash-icon button appears there for some attestations, such as ended ones on automatic or information-only controls. For the others, an actions menu holds the item **Clear attestation**.